An agency account manager has signed a new client, a logistics executive with a dry, blunt style and strong views on a few subjects. He needs a writing workspace that reflects how this client sounds and what the client talks about.

In TechWolf's Content Studio plugin, the `setup-content-studio` skill sets up a new content studio for a person. It works in two steps. First it copies the plugin template. Then it adapts that copy to the person's voice, themes and content types through interactive discovery. For this client, voice means the blunt style, themes are the subjects the executive cares about, and content types are the formats the client will publish in. The manager would ask for a content studio to be created for the executive and take part in the discovery.